**The browser use tool and the computer use tool in one `tools` array**

`browser_toolset_20260801` does not need a request to itself. The Claude API accepts it in the same `tools` array as your custom tools and other Anthropic-provided tools, and that includes whichever versions of the computer use tool the chosen model accepts. Declared together, the two tools operate independently and measure positions differently. A browser coordinate refers to pixels in the viewport, while a computer use coordinate refers to pixels in a screenshot of the desktop.